During March a vineyard bought a new bottling line and scrapped an old tractor. Luca, its controller, wants to be sure the monthly equipment charge reflects both events before he signs off. The journal-entry-prep skill, part of Anthropic's Finance & Accounting plugin, gives four considerations for fixed asset depreciation. Depreciation should be run from the fixed asset register or schedule. New additions need checking to verify that they were set up with the correct useful life and method, which applies to the bottling line. The preparer should also look for disposals or impairments that require a write-off, and the scrapped tractor is a disposal to examine. The fourth point is consistency between book and tax depreciation tracking. The skill assists with the workflow and does not provide financial advice, so it expects review by qualified financial professionals before anything is posted.